Taking a task assigned in Jira all the way to a pull request, meaning a proposed code change ready for review, is work that Delivery Hero hands to an autonomous agent. Between those two points the agent writes the code, runs tests and iterates on them. Built with Claude Opus 4.5 as the primary coding model, this software delivery agent is called Herogen, according to the Claude customer case study about Delivery Hero.